**Three coverage states on a HIPAA-ready Claude API organization**

Anthropic's Business Associate Agreement (BAA) covers HIPAA-ready services, including the first-party Claude API. It does not cover every API feature, and each feature on a HIPAA-ready API organization falls into one of three states.

*Covered.* The Messages API is an Eligible Service under the BAA, along with six of its features: prompt caching, structured outputs, memory, web search, the bash tool and the text editor tool. That list is closed, so a Messages API feature missing from it is outside the BAA. The Token Counting API, Models API, Org Management API, Compliance API and Computer Use are also Eligible Services. The six Messages API features and these five services are covered under versions of the BAA accepted after 4/1/26.

*Not covered and not accessible.* Five features are outside the BAA and cannot be reached by HIPAA-ready API users: the Batch API, the Files API (beta), the Skills API (beta), Code Execution and Web Fetch. Web search and Web Fetch therefore sit in opposite states despite their related names.

*Available, with uncovered data flows.* External MCP works on a HIPAA-ready API organization, but sending data to third parties through it is not covered by Anthropic's BAA. An administrator who enables External MCP is responsible for ensuring that the workforce uses it in compliance with applicable legal obligations.

The third state shows that a feature working on a HIPAA-ready organization does not establish that the BAA covers it.